`window.zoomCampaignSdk.native` is what an Android or iOS integration of Zoom Virtual Agent injects on readiness, according to the "Native Bridge (Android/iOS)" step of the Zoom plugin's Virtual Agent 5-Minute Runbook in Anthropic's anthropics/knowledge-work-plugins repository. The same step says to wire three callbacks:

- `exitHandler`
- `commonHandler`
- `support_handoff`

This native bridge step is the fourth of the runbook's five.